**Claude Platform 101: questions and answers**

**What is it?**
Claude Platform 101 is a Claude Academy course that teaches developers to build on the Claude Platform from the ground up. It runs about 1.5 hours and has one quiz.

**I have only used Claude in a chat window. Is that enough?**
Yes. The course suits developers who have only chatted with Claude as well as those who have made a few API calls. Prior agent experience isn't required, and neither is prior experience building with LLMs, since each lesson builds on the one before it.

**What should I already know?**
You should be comfortable reading and writing code in at least one language and have basic familiarity with the command line.

**Which accounts do I need?**
Calls to the Claude API need a Claude Console account and an API key from platform.claude.com. Look at the Billing page in the Claude Console before your first call. If the account shows no credit, add some there.

**Which languages do the demos use?**
Most use the Python SDK. Three lessons use the TypeScript SDK: "Your first API call", "What is tool use?" and "Building with Claude Code".

**If Claude Code can write API code for me, why learn the rest?**
Claude Code can indeed be used to build with the Claude API, and a standalone lesson shows how. The developer still has to review the code that the agent writes, and that review depends on knowing what good code looks like, which the other lessons teach.

**Will I get code to reuse?**
Most lessons include a code demo that you can adapt for your own projects.